**Keeping the extracted value and its code together**

A FHIR condition can hold both the value extracted from a clinical note and the code that a terminology lookup found for it. The structure for this is a `CodeableConcept` placed in `Condition.code`, shaped as `{text: value, coding: [{system, code, display}]}`. Its `text` receives the extracted `value`, and the terminology check result feeds the `coding` array. Anthropic's clinical-note-extract skill, from the anthropics/healthcare repository, produces this shape in its optional FHIR export.